An on-call engineer searches the Claude apps gateway's audit log for a colleague's blocked request. The first `guardrail.trace` event he opens has an empty `filters` list, and he nearly concludes that nothing was recorded.

He should keep reading. When an Amazon Bedrock upstream in `gateway.yaml` sets `guardrail_trace: true` (Claude Code v2.1.314 or later on the gateway server), the gateway writes a `guardrail.trace` event whenever a guardrail filter fired or the guardrail's action is `INTERVENED`. A single streamed request can produce several of these events, and one of them can carry an empty `filters` list.

The reliable approach has two steps. First he locates the colleague's events by `email` or by `sub`, the user ID. Then he reads every event that shares the same `request_id`.